**New here. What exactly is a "thread" in a Managed Agents session on Bedrock, and how many can a session have?**

A session thread is an execution thread that lives within a session. In the beta Managed Agents API on Amazon Bedrock, every session has exactly one primary thread. On top of that it can have zero or more child threads, so a session may consist of the primary thread alone or of the primary thread plus several children. The API represents each thread as a `BetaManagedAgentsBedrockSessionThread` object with `type: "session_thread"`, its own `id`, and a `session_id` pointing to the session that contains it.